**Worked Example: Three Institutions Apply from a Vendor's Link**

A city agency, a private university, and a public university each use Claude inside a vendor's coding assistant. The vendor has asked each one to apply for zero data retention or Enterprise Frontier Safeguards (in beta) in the Verification Portal, Anthropic's site for applying to programs.

For a company, the baseline includes its legal name and addresses, its registration country, number, and date, and its majority owner with any record of ownership. It also includes one or more publicly available figures with a source, chosen from revenue, valuation, funding raised, or employee count. The person applying adds a government ID and selfie if the portal hasn't yet verified their identity.

**The city agency** is a public body. It adds a government web page that names it. It can leave out the finance figure, the majority owner, and the registration details. If it were a separate legal entity, or a government-owned or controlled lab, enterprise, or fund, registration details would still be required. If the portal asks the agency for a business check, the agency talks to its account team or contacts support before starting it.

**The private university** adds an accreditation ID. The registration number is the only item that it can skip, so it still collects a finance figure and the majority owner.

**The public university** adds both an accreditation ID and a government web page that names it. It can skip three items, which are the finance figure, the majority owner, and the registration number.